**A valid signature shows the sender; the owner needs another check**

Proof that Anthropic's transparency log service produced a checkpoint comes from a valid signature by a key that Anthropic lists in its published key fingerprints. Proof that the checkpoint describes your organization's Access Transparency log comes from elsewhere in the signed text. In this beta Compliance API feature, take your organization UUID, form `axt.anthropic.com/<organization UUID>`, and require the checkpoint's origin line to equal it. The `origin` value that `GET /v1/compliance/transparency_log/keys` returns is not an acceptable reference for this comparison.